The Python quick start for Claude's Rate Limits API, part of the Admin API, prints an organization's limits group by group. `anthropic.Anthropic()` takes the Admin API key from the `ANTHROPIC_API_KEY` environment variable, as the CLI does. Iterating the result of `list()` fetches further pages automatically.

```python
client = anthropic.Anthropic()

rate_limits = client.organization.rate_limits.list()

# Automatically fetches more pages as needed.
for entry in rate_limits:
    models = f" ({', '.join(entry.models)})" if entry.models else ""
    print(f"{entry.group.type}{models}")
    for limit in entry.limits:
        print(f"  {limit.type}: {limit.value}")
```

Each entry yields a header line with its group type and any models, then one indented line per limit.